**Root-path POST requests under Claude Tag's credential-minting block**

**Block requests that mint new credentials**, on a Claude Tag federated Google Cloud identity, refuses `POST` requests whose whole path is `/`, `/upload`, `/download`, or `/resumable` on a Google API host other than `BUCKET_NAME.storage.googleapis.com` (current behavior, may change). To delete several Cloud Storage objects at once, confirm that the connection's **Allowed hosts** cover the host in use. On a regional endpoint, put the bucket name in the path, as in the first line below. For a bucket named `upload`, `download`, or `resumable`, use the bucket's own host, as in the second.

```
POST https://storage.us-central1.rep.googleapis.com/BUCKET_NAME?delete
POST https://upload.storage.googleapis.com/?delete
```